**`ANTHROPIC_*` environment variables for a federated EKS pod**

`ANTHROPIC_IDENTITY_TOKEN_FILE`, `ANTHROPIC_FEDERATION_RULE_ID`, `ANTHROPIC_ORGANIZATION_ID`, `ANTHROPIC_SERVICE_ACCOUNT_ID` and `ANTHROPIC_WORKSPACE_ID` configure an EKS pod that authenticates to the Claude API through Workload Identity Federation with a projected service-account token. The first gives the token's file path, and the others hold IDs. `ANTHROPIC_WORKSPACE_ID` is required when the federation rule covers multiple workspaces.

```yaml
env:
  - name: ANTHROPIC_IDENTITY_TOKEN_FILE
    value: /var/run/secrets/anthropic.com/token
  - name: ANTHROPIC_FEDERATION_RULE_ID
    value: fdrl_...
  - name: ANTHROPIC_ORGANIZATION_ID
    value: 00000000-0000-0000-0000-000000000000
  - name: ANTHROPIC_SERVICE_ACCOUNT_ID
    value: svac_...
  - name: ANTHROPIC_WORKSPACE_ID
    value: wrkspc_...
```